`agentpolicy resume`, in the openshell-policy reference for Claude Managed Agents on NVIDIA OpenShell, recovers sessions that were refused during a stop. It finds them through the ledger, where `agentpolicy stopped` wrote a `refused` entry naming each session's environment; listing work items is the worker's route, so the ledger is the way in. With the operator's API credential it reads each covered session's work item, force-stops those still `stopping`, and sends those sessions `user.interrupt` to close the open tool call, writing a `release` entry per step. The session's next message then runs. No work is cut off, since no worker serves a refused session.